**Length of `drop` and `deny` reasons**

A hook's `drop` reason and a `config.set` `deny` reason in Claude Code mods are each limited to 4,096 characters. On Claude Code v2.1.292 or later, a longer reason loses its end, and the drop or deny still applies. On earlier versions there's no cut, and the hook fails instead. A mod (a plugin with a hooks module) that supports those versions should keep reasons within the limit.